**Code review: adding `user_profile_id` on `bedrock-runtime` with an earlier Python SDK**

A team calls Claude on Amazon Bedrock (`bedrock-runtime`) through an earlier version of the Anthropic Python SDK. They want each request attributed to an end customer through a user profile ID. The profiles are created in their Claude Platform on AWS organization. The change adds one option to the existing request call:

```python
extra_body={"user_profile_id": "uprof_011CZkZCu8hGbp5mYRQgUmz9"},
```

**Approved: the mechanism.** With an earlier SDK version you put `user_profile_id` in the request body yourself, and `extra_body` does that. Everything else in the body should stay untouched, since the SDK derives the URL from the body's `model` and, for streaming calls, from `stream: true`.

**Caution for ports to other languages.** The option has other names: `body` in TypeScript, `MessageCreateParams.FromRawUnchecked()` in C#, `option.WithJSONSet()` in Go, `.putAdditionalBodyProperty()` in Java, `extraBodyParams` in PHP, `request_options: {extra_body: {...}}` in Ruby and `.extra_field()` in Rust. A literal translation would go wrong in TypeScript and C#, where the option replaces the entire body. There, every request field has to be supplied together with `user_profile_id`.

**Noted: the profile's home.** Amazon Bedrock permits an organization on Claude Platform on AWS in place of one on the Claude API, so this choice is valid. The trade-off is that the enforcement fields of those profiles don't always report restrictions or bans. Creating the profiles there uses Claude Platform on AWS's base URL and authentication, and the calling principal needs the user profile IAM actions.